**Q: I run a usage-based Claude Enterprise account. I assumed I'd need to buy usage credits so people don't run out of their allowance. Where do I do that?**

You don't need to, because usage credits don't apply to current usage-based Enterprise plans. Usage credits exist to cover work done after a member exhausts the usage included with a seat, and a usage-based Enterprise plan has no included allowance to exhaust. Every bit of usage on that plan is billed at API rates, starting from the first token.

The plans that do use usage credits are Team plans and seat-based Enterprise plans, where each Standard or Premium seat comes with an included usage limit that a member can reach.